**Claude is acting oddly in just one of our Slack channels and nobody knows why. Is that something the Claude Tag API helps with?**

Yes. Unexplained behavior in a single channel is one of three cases where auditing settings through the Claude Tag API fits, because the API shows the settings that apply in the channel and whether each came from the channel, its workspace, or your organization-wide Slack defaults. The second case is needing to know where access to a sensitive system is attached. The third is having to report how Claude is configured in every channel. The API is in beta and open to Claude Enterprise organizations only.